An engineering manager is writing an onboarding note for new hires. She wants a few sample questions that they can put to their coding agent about the team's automated test results, and she wants those questions to be ones the tooling is meant for.

The testdino-runs skill in the TestDino plugin (GitHub repository anthropics/claude-plugins-community) names four good requests:

- show failed runs on a branch
- inspect flaky tests
- summarize one test run
- debug a failing testcase with history

A flaky test is one whose result varies from run to run. The skill's preferred flow has tools for this work: `list_testruns` finds the relevant run, `get_run_details` covers one specific run, and `debug_testcase` provides historical debugging context for a failing test. She can copy the four requests into her note, and new hires can add their own branch or testcase names.